**Q: We keep about forty `.json` schema files in a shared repo. Must I write matching classes in our language before Claude can answer in those shapes?**

No classes are needed. Structured outputs, the Claude API feature that makes Claude's response follow a JSON schema sent with the request, take the schema as plain JSON. Read the file and pass its contents in `output_config.format`. This raw-schema route exists for schemas that don't start as a type in your programming language: ones loaded from a file, lifted from an OpenAPI spec, or built by code at runtime. Check each file before sending it. Every object needs `additionalProperties` set to `false`, unsupported features return a 400 error, and keywords that aren't part of JSON Schema have to be removed.